A startup sells desktop form-filling to small accounting firms and shows a token estimate before each job. The developer's homemade estimator counts the characters in the request JSON, and it comes in thousands of tokens low whenever Claude Opus 5.5 is given control of the screen.

Character counting misses the overhead of Claude's computer use tool. The entry `{"type": "computer_toolset_20260801"}` is one short line, but it brings in member tool definitions and a tool use system prompt worth about 4,500 input tokens with the default members.

Claude Platform offers two better measurements. Before a job, the token counting endpoint estimates the count in advance. After the call, the `usage` field of the response reports the exact count for that request. He drives the on-screen preview from the token counting endpoint and records the `usage` figure as the real number.